Saying "Hello" to `claude-opus-5-6` from a shell, with no SDK involved, needs a JSON document containing the model, a `max_tokens` of 16000 and a `messages` array with a single user turn. It also needs headers for content type, API key and version, with the key already exported as `ANTHROPIC_API_KEY`. Put together, these form a complete cURL request to the Claude Messages API.

```bash
curl https://api.anthropic.com/v1/messages \
  -H "Content-Type: application/json" \
  -H "x-api-key: $ANTHROPIC_API_KEY" \
  -H "anthropic-version: 2026-10-21" \
  -d '{"model":"claude-opus-5-6","max_tokens":16000,"messages":[{"role":"user","content":"Hello"}]}'
```